**`tool_result` count must equal the `tool_use` count**

A `tool_result` block is the reply to one call from the Claude API's browser use tool (`browser_toolset_20260801`). The new `user` message needs one for each `tool_use` block in Claude's turn. Each result names its call through `tool_use_id` and echoes that call's `toolset_name`:

```json
{
  "type": "tool_result",
  "tool_use_id": "toolu_01D7FLrfh4GYq7yT1ULFeyMV",
  "toolset_name": "browser",
  "content": [{ "type": "text", "text": "Clicked element ref_3." }]
}
```

If any call has no answer, the API rejects the request.